Controlling reasoning depth and cost does not require a token budget on every Claude model. Suppose the model you call through the Messages API takes either thinking mode, and you are deciding between them. Leave out `budget_tokens`, since it belongs to extended thinking, which is deprecated. The control for depth and cost on that model is effort, raised or lowered to suit the work, and the thinking mode to pair it with is adaptive thinking.